A policy graduate has an idea for making government work better, but she has never held a software job and doubts that she can start a technology company. Vulcan Technologies offers a comparable case. The YC S25 startup, which tackles the complexity of regulatory code, was co-founded in April 2025 by CEO Tanner Jones and Aleksander Mekhanik. According to Anthropic's November 2025 article on YC startups building with Claude Code, neither had a traditional engineering background. Mekhanik studied ML and mathematics in college. Jones had last programmed in a high school AP JavaScript class, where the code was written with pen and paper. They believed there had to be a product that could make government work better for citizens, and they built their first prototype using Claude.